The CONTRIBUTING.md of the Claude Cookbooks tells notebook authors to use current Claude models and lists them as `claude-opus-5-5`, `claude-sonnet-5-5`, `claude-fable-5-1` and `claude-haiku-5-5`. It recommends model aliases for better maintainability when they are available and says never to use dated model IDs. It calls `claude-haiku-5-5` "a good low-cost default for examples." The guide adds that Claude will automatically validate model usage in PR reviews.